**Q: I'm building a per-platform lookup table of model IDs. How many distinct values does Claude Sonnet 5.6 need?**

Two. Amazon Bedrock, on its `bedrock-runtime` endpoint, uses `global.anthropic.claude-sonnet-5-6`. These five platforms all take the plain `claude-sonnet-5-6`:

- Claude API
- Claude Platform on AWS
- Claude Models on Google Cloud (Anthropic managed)
- Claude Models on Google Cloud (Google managed)
- Microsoft Foundry

Keep the two AWS rows separate in your table, since Claude Platform on AWS shares the Claude API's ID and Amazon Bedrock does not. The Bedrock value also deserves a comment: its `global` prefix permits AWS to route requests worldwide. Keeping requests in one geography takes that geography's prefix, which Claude Sonnet 5.6 might not accept, so check first.